**I thought Claude Academy's "Introduction to evals" course only covered work you do before shipping. Is there nothing for those of us already in production?**

It does cover the production stage. The Claude Academy course "Introduction to evals" has a part named "After launch", and that part contains one lesson: "Evals in production: CI, batch, and drift". As the title shows, its three named topics are CI (continuous integration), batch, and drift.

You may have missed it because it is the smaller of the two lesson parts, with a single lesson against the three in "Before launch". In the course order, it is the last lesson, and the course quiz comes directly after it.